**Deleting the `httpx` import instead of migrating it**

Some modules import `httpx` for one small purpose, such as building a timeout for the Claude API client. With the `anthropic` Python SDK 1.x, which runs on the `httpx2` fork, the preferred fix in that case is to drop the import and take the class from the SDK:

```python
import anthropic

client = anthropic.Anthropic(timeout=anthropic.Timeout(60.0, connect=5.0))
```

Four re-exports serve this purpose, each already `httpx2`-based and unchanged by the upgrade: `anthropic.Timeout`, `anthropic.DefaultAioHttpClient`, `anthropic.DefaultAsyncHttpxClient` and `anthropic.DefaultHttpxClient`.